**`resource/drop-user-groups` OpenTelemetry Collector processor**

`resource/drop-user-groups` is an OpenTelemetry Collector `resource` processor that deletes `user.groups` from the resource in the pipelines that list it. It matters for Claude Code terminal sessions behind the Claude apps gateway when the Prometheus remote write exporter has `resource_to_telemetry_conversion` on. That option overwrites each data point's `user.groups` with the resource's value, which stays old after a mid-session group change. Added to the metrics pipeline's `processors`, ahead of the exporter, it lets each series take its `user_groups` label from its own data point.

```yaml
processors:
  resource/drop-user-groups:
    attributes:
      - key: user.groups
        action: delete
```